A chain of veterinary clinics runs an appointment-booking agent on Claude Managed Agents, and its developer keeps a spreadsheet that numbers every change she ships. The spreadsheet is already one row behind.

The Anthropic Terraform provider exposes that number for her. Each change to an agent publishes a new version, and the `version` attribute records it: 1 at first, then higher after every apply that changes the agent. For an `anthropic_beta_agent` resource named `booking` (a `beta_` type, so it calls a beta API), she can read the attribute in her configuration:

```hcl
output "booking_agent_version" {
  value = anthropic_beta_agent.booking.version
}
```

A session can name that version together with the agent's ID to stay on it. A session that gives the ID alone uses the latest version.